# Choosing what to ask Claude Tag to produce from Slack

Claude Tag, Claude in Slack, converts discussion into whichever artifact you name. An artifact means a generated document, page, chart or file posted or linked in the thread for the team's use, not a chat reply. The state of the discussion tells you which to request.

**The thread reached a decision and needs a record.** Ask in that thread:

```text
@Claude turn this thread into a one-page decision doc: what we decided, the options we rejected, and why.
```

**A customer is waiting for the answer the thread worked out.** Ask in the same thread for a sendable reply:

```text
@Claude draft a reply I can send to the customer based on this discussion. Keep it under 150 words.
```

**The outcome is work to be tracked.** With an issue-tracking connection such as Linear, Jira or Asana on the channel, Claude can create the ticket:

```text
@Claude file this thread as a ticket, assign it to the owner we discussed above, and post the link here.
```

**People need something to open, like a dashboard or status page.** Ask for a page. Claude publishes it on claude.ai, links it in the thread and revises it when you ask in that thread. Access to the channel grants access to the page.

**The inputs are still trickling in.** Keep a capture channel, one place where you forward messages and ideas as you find them, and request a synthesis once the artifact is due:

```text
@Claude go through everything posted in this channel this month and synthesize it into an outline for the planning doc.
```